The search in a university library's question-answering tool usually finds the right passage, but the engineer maintaining it notices that it often sits third in the list. He wants a number that rewards putting a correct result at the top.

Mean Reciprocal Rank (MRR) is that number. The Claude Cookbook guide "Retrieval augmented generation" computes the per-query value with this Python function:

```python
def calculate_mrr(retrieved_links: list[str], correct_links: set[str]) -> float:
    for i, link in enumerate(retrieved_links, 1):
        if link in correct_links:
            return 1 / i
    return 0
```

Counting starts at 1, so a correct link in first place scores 1, second place scores 1/2 and third place scores 1/3. The function returns at the first link found in `correct_links`, which means later correct links add nothing. A query with no correct link among those retrieved scores 0. Averaging the values over all queries gives the MRR.